**A developer sandbox asks to borrow production's access**

A dog-training app's live coach runs on EKS and reaches the Claude API without a stored key. Developers now want their sandbox pods to work as well, and the quick proposal is to trim the existing pattern until it catches both.

The pattern is the `subject_prefix` of a federation rule in Workload Identity Federation (WIF), and it determines which tokens can be exchanged for an Anthropic token. Widening one prefix to cover several environments is the approach to avoid. Production, staging and development AWS workloads should each have a distinct rule, and every rule's `match` block should be the narrowest that fits. With illustrative namespaces, the three `subject_prefix` values could be:

```
system:serviceaccount:coach-prod:inference-worker
system:serviceaccount:coach-staging:inference-worker
system:serviceaccount:coach-dev:inference-worker
```

The sandbox gets a new rule, and the production rule stays as it is.